**Who sets spend caps, seats and routing rules across a tenant**

Suppose an agency using Claude for Government needs someone to create organizations, distribute seats, set spend caps, write routing rules, configure sign-in and provisioning, or change tenant-wide configuration. All of this work is done in the tenant admin portal, and a place on the tenant administrator list opens every page of it. The same membership lets that person step into any organization's admin view and take action on the organization's behalf.